A payroll software vendor revoked the old signing root on Claude's connection to its support tools and added a new one. The server certificate that the team issued earlier has months left, so the developer intends to keep it.

Remaining validity covers only one of two conditions. A server certificate that an organization issues for an MCP tunnel in Claude Enterprise must be within its validity period, and it must be signed directly by a certificate authority (CA) that is active on the tunnel. Active means that the CA has been added and is not revoked or expired. The existing certificate was signed by the revoked root, so it no longer qualifies.

The developer needs to issue a new server certificate from the new root. The root has to sign it directly, so a signature from an intermediate beneath that root doesn't meet the issuer requirement.